`cited_text` is the field in which the Claude API's citations feature returns the passage being cited from one of your documents. Its contents are not counted toward output tokens. For an application that currently prompts Claude to write out direct quotes, switching to citations might therefore reduce cost, since the quoted material arrives in a field that is left out of the output token count.